Someone who has just added ORTEX to Claude may want to know what it can do, which data is available, or how to begin using it. The ORTEX plugin, a Claude marketplace plugin for ORTEX's proprietary stock and financial data, includes a skill meant for those moments. That skill gives an introduction to the plugin, and its name is `get-started`.